The Zoom QSS API has 3 endpoint operations on 3 path templates in the inventory kept by the partner-built Zoom plugin for Claude (`skills/rest-api/references/qss.md`). Every one is a GET request for a QoS summary. Two tags group them: Dashboards holds 2 operations and Video SDK Sessions holds 1.

```
Dashboards
GET /metrics/meetings/{meetingId}/participants/qos_summary
GET /metrics/webinars/{webinarId}/participants/qos_summary

Video SDK Sessions
GET /videosdk/sessions/{sessionId}/users/qos_summary
```